Making sure that code gets a vulnerability check before it is merged, with a consistent process for the whole team, is a job for automation at the pull request stage. Claude Code provides this through its security review GitHub action. After a team installs and configures that action, every pull request is reviewed for security vulnerabilities when it is opened, without anyone running a command.